Environment-based configuration of a Claude Platform on AWS client takes two variables. `AWS_REGION` holds the AWS region, and `ANTHROPIC_AWS_WORKSPACE_ID` holds the ID of the Claude workspace to which requests are routed. With both set, the PHP client needs no arguments:

```php
new Anthropic\Aws\Client()
```

Constructor arguments are the alternative:

```php
new Anthropic\Aws\Client(awsRegion: '...', workspaceId: '...')
```

Neither value is optional. Omit one and the client throws during construction, before any request is sent.